**How to verify a Keycloak realm before Claude Managed Agents use it**

A self-hosted Claude Managed Agents deployment signs workload authorization grants, and a Keycloak realm can act as the authorization server that accepts them. Keycloak doesn't check `typ`, `agent_id`, or `resource`, so the realm's configuration stands in for those checks. Before the realm goes into use, run the tests for accepting grants. That includes the tests that belong to the deployment's operator.

1. **Create a test agent's user.** Add it the way you add any agent: a Keycloak user with no group, linked to the agent on the **Identity provider links** tab. On the **Role mapping** tab, give it the role of every scope.
2. **Prepare each call.** Every call needs a new session and a vault credential that has every scope.
3. **Run each configuration test as a cycle.** Make one change in Keycloak, have the test agent call a tool, and read the session's deployment log. Then undo the change and make the same call again. It must work.
4. **Have the operator run the scope test.** For Keycloak, the scope that the operator adds is `roles`, and the result must be `invalid_scope`.
5. **Handle failures.** When a test fails, fix the check that it covers, and then repeat every test, including those that passed.
6. **Delete the test user.** Anyone who can start the test agent's sessions holds every scope, so remove its user after any round of testing.